# Pre-save checklist for a Managed Agents roster

Run through these checks before calling `agents.create()` or `agents.update()` on a Claude Managed Agents (beta) coordinator, the agent that delegates to a roster of other agents.

**1. Do the inference geography pins agree?**
An agent can pin where inference runs through `model.inference_geo`. Across one team, only two arrangements are accepted.

| Coordinator | Roster members | Result |
|---|---|---|
| Unset | All unset | Valid |
| Pinned | All pinned to that same value | Valid |
| Pinned | One or more unset | 400 validation error |
| Pinned | One pinned to another value | 400 validation error |
| Unset | One or more pinned | 400 validation error |

**2. Will a session override break the agreement?**
The same 400 is returned when a `model` override at session creation changes any pin and leaves the team mismatched. Overrides from `agent_with_overrides` reach the coordinator and its `self` copies, while members referenced by ID keep their own configuration. Overriding the coordinator's pin therefore puts it out of step with those members.

**3. Does the platform accept the type?**
Amazon Bedrock allows only `{"type": "coordinator", "agents": [...]}` and offers no advisor models. On other platforms, `multiagent_20261001` depends on the `managed-agents-2026-04-01` beta header, which the SDK adds to `client.beta.agents.*` and `client.beta.sessions.*` calls. When the API rejects the type, report the error and leave the beta headers as they are.

**4. Is any member itself a coordinator?**
Delegation goes one level deep. Listing an agent that has its own `multiagent` field, of either type, fails the create or update with a validation error.